Anthropic's guide "The Code Modernization Playbook" includes a chapter titled "Three trends blocking digital transformation." The trends it examines are decreasing developer productivity, difficulty with talent acquisition and retention, and rising technical debt and security risks. The chapter opens by observing that many IT and engineering organizations struggle to achieve tangible return on investment (ROI) from digital transformation, even though they have invested significantly in the tools, platforms and talent meant to support it.